**Q: Is there a quick way to see which permission my key is missing on a Compliance API 403, without logging in to an admin page?**

Yes, read the error message. A 403 for insufficient scope has the type `permission_error` and means the key in `x-api-key` is valid but holds none of the scopes (key permissions) the endpoint accepts. For example:

```text
Missing required scopes. Got: ['read:compliance_user_data'] Needed one of: ['read:compliance_activities', 'read:org_audit']
```

- `Got:` lists the scopes your key carries.
- `Needed one of:` appears for read endpoints, where any single listed scope is enough.
- `Needed:` appears for delete endpoints and names the required scope.

You don't need the Claude Console or claude.ai for the comparison. In code, match on the status and `error.type`, because message wording might change.